Since IT changed the proxy rules, Elena in sales can't sign in to Microsoft 365 from Claude, and a colleague who is signed in finds that Claude can't read some files.

Their Claude Desktop on 3P uses a PAC (proxy auto-configuration) script pinned with `egressProxyPacUrl`, a key that needs version 1.44121.1 or later. If the script sends one of the local Microsoft 365 connector's hosts to a proxy that blocks the host or requires a sign-in, the connector's requests to that host can fail, with these symptoms.

The administrator has two fixes:

- Allow the host at the proxy without a sign-in.
- If the firewall allows direct connections to Microsoft, have the script return `DIRECT` for that host and for the Microsoft Graph host, then restart Claude Desktop.